**I thought starting a fresh memory store meant either copying everything over or losing access to the old notes. Is there a middle path?**

Yes: attach both stores to the session. In Claude Managed Agents, where memory stores are in beta, a store that has outgrown its useful scope can stay attached with `read_only` access while a fresh store is attached for new content. The agent reads from the two stores and writes only to the fresh one, so nothing needs to be copied.

Don't archive the original if you plan to do this, because an archived store can't be attached to new sessions. Also, on Claude Platform on AWS and Claude Models on Google Cloud (Anthropic managed), sessions on self-hosted environments can't use memory stores.